**Test plan: boundary values for a browser use executor**

The browser use tool in the Claude API (`browser_toolset_20260801`) hands every call to an executor, the code in your application that drives the browser. Claude is told each member tool's numeric ranges, but the API does not enforce them, so they belong in your test suite. This plan covers five members.

| Member | Setting | Accept | Reject | When omitted |
| --- | --- | --- | --- | --- |
| `scroll` | `scroll_amount` (scroll-wheel notches) | 1, 10 | 0, 11 | 3 |
| `key` | `repeat` | 1, 100 | 0, 101 | 1 |
| `hold_key` | `duration` (seconds) | 0, 30 | -1, 31 | required |
| `wait` | `duration` (seconds) | 0, 30 | -1, 31 | required |
| `read_page` | `depth` | 1 and above | 0 | 15 |

Add these cases for values that are not numbers:

1. `scroll_direction` passes for `"up"`, `"down"`, `"left"` and `"right"` only, and the coordinate in the `scroll` target lies inside your viewport.
2. `key` handles all three forms of `text`: one key (`"Enter"`), a chord joined with `+` (`"ctrl+a"`), and a sequence separated by spaces (`"Backspace Backspace"`).
3. `type` given the text `Enter` writes those five letters at the current focus, because it enters its string literally.

Two output ceilings also need fixtures. Load a page whose accessibility tree is very large and confirm that `read_page` returns no more than 50,000 characters and states that the text was capped, which lets Claude retry with a lower `depth` or a `ref` that selects one subtree. Then load a page with 40 buttons, send `find` a natural-language `query` that matches them all, and confirm that at most 20 matches come back, each carrying a reference tag in the `read_page` style.